**Q: Okta is asking me for an ACS URL and an Entity ID for Claude, and I've been hunting around for a while. Where do these values live?**

They're shown in the WorkOS setup flow, which you launch from Claude's Identity and access settings. The SCIM credentials for automated user provisioning come from the same flow. The address depends on your organization type:

- Team and Enterprise plans: claude.ai/admin-settings/identity
- Console organizations: platform.claude.com/settings/identity

Start the SSO setup flow on that page and leave it open next to the Okta Admin console while you work. You'll copy the ACS URL into Okta's Single sign-on URL field and the Entity ID into its Audience URI field, so having both windows visible saves switching back and forth.